**Q: How long can `SKILL.md` get? Mine is around 450 lines and still growing.**

For optimal performance, keep the body of an Agent Skill's `SKILL.md` under 500 lines. At roughly 450 you are approaching that limit, which is the point to start splitting content into separate files.

Move detailed material out, such as an API reference into `reference.md` or usage examples into `examples.md`, and leave pointers in `SKILL.md`. Once Claude loads `SKILL.md`, each of its tokens competes with conversation history and other context, whereas the additional files are read only when needed.